A product manager at an online pet supply shop is drafting a roadmap for AI customer help. He wants to see how another seller went from a modest start to a full system.

Anthropic's "Building Effective AI Agents" guide traces an unnamed e-commerce platform through five phases:

1. A single agent handled customer inquiries, proving value.
2. A routing pattern separated order status, product questions and complaints.
3. Specialized agents took each category, with shared context.
4. A multi-agent system coordinated inventory, payment and shipping.
5. Evaluator agents, which assess output and give feedback, served quality assurance and continuous improvement.

The guide uses this journey to show that an architecture should evolve with needs, with complexity added only when it delivers measurable value. The manager's roadmap could open with one inquiry agent and treat the later phases as steps to be justified by results.